Reflection is part of how the Anthropic Java SDK operates, which raises the question of whether an application calling the Claude API can still be processed by ProGuard or R8. It can, thanks to keep rules that ship in a configuration file. Either tool should find and apply those rules on its own, and copying them by hand remains an option if needed. The artifact published with that file is `anthropic-java-core`, on which `anthropic-java` depends.